The `span.outcome_evaluation_start` event marks the moment a grader begins evaluating one iteration loop of an outcome in Claude Managed Agents (beta). The grader checks the agent's artifact against the outcome's rubric. Besides its type, the event carries `id`, `outcome_id`, `iteration` and `processed_at`:

```json
{
  "type": "span.outcome_evaluation_start",
  "id": "sevt_01def...",
  "outcome_id": "outc_01a...",
  "iteration": 0,
  "processed_at": "2026-03-25T14:01:45Z"
}
```

`iteration` counts revisions from zero. The first evaluation is `0`, the re-evaluation following the first revision is `1`, and later ones continue the count.